Giving a team lead permission to run smart reports in Claude Enterprise takes three steps: open the access screen, add the person, and choose their scope. The person is found by name or email under "Add people", and the scope is set in the "Can run reports on" column of the "People with access" list. All of this happens on the "Who can run reports" screen, reached through "Manage access" in Analytics > Smart reports (claude.ai/analytics/insights).